**Q: If I use the dcf-model skill from Anthropic's financial-services repo, what do I actually get back?**

You get one Excel workbook. The dcf-model skill, part of the model-builder agent plugin in the anthropics/financial-services GitHub repository, tells Claude to name the file like this:

```
[Ticker]_DCF_Model_[Date].xlsx
```

The workbook has two sheets. The DCF sheet holds the complete discounted cash flow model with Bear, Base and Bull cases, plus three sensitivity tables at the bottom. The WACC sheet holds the cost of capital calculation (WACC is the weighted average cost of capital). The skill lists five key features: a case selector that takes 1, 2 or 3, a consolidation column built with INDEX/OFFSET formulas, color-coded cells, cell comments on all inputs, and professional borders.